For a month, the maintainer of a library catalog assistant has treated a quiet inbox as proof that no session raised a concern. Then she opens the results page on her self-hosted Claude Managed Agents server and sees several flagged sessions that she was never emailed about.

Risk detection, which reviews agent sessions, assigns two risk levels, and both get a flag. They differ in notification:

| Risk level | Flagged | Emailed |
| --- | --- | --- |
| **High risk** | Yes | Yes, after a daily check, if email is set up |
| **Medium risk** | Yes | No |

A session that an administrator has dismissed isn't emailed either. Her surprise sessions were Medium risk, so no message was ever due. To keep track of that level, she has to look at the flagged sessions directly instead of waiting for mail.